At `github.com/anthropics/ClaudeForFoundationModels` lives Claude for Foundation Models, a Swift package in beta. It gives apps on Apple platforms access to Claude as a server-side language model inside the Foundation Models framework. The mechanism is protocol conformance: Claude is made to satisfy the framework's `LanguageModel` protocol. As a result, a `LanguageModelSession` backed by Claude handles `respond(to:)`, streaming, guided generation and tool calling in the same way as a session backed by Apple's on-device model.